**Q: What does `user_profile_not_billable` tell me? The approval itself succeeded, so I thought billing was guaranteed.**

A finished approval doesn't prove that the organization can be charged. In Linked billing (a Claude Platform OAuth beta feature), requests billed to an organization get `user_profile_not_billable` until that organization has billing set up.

One way to end up there: the approving account belonged to no Claude Platform organization. The approval page then offers **Set up Claude Platform**, which opens the Claude Console so the person can create an organization and afterwards brings them back to the approval. They can complete the link while the new organization still has no billing. Ask the customer to set up billing for that organization, since requests billed to it keep getting this error until they do.